Window polling is a way of reading the Activity Feed in Anthropic's Compliance API by periodically querying a time range set with `created_at.gte` and `created_at.lt`. It is the pattern to choose when three conditions describe the pipeline: it runs on a fixed schedule, its owners prefer stateless workers, and it can tolerate windows that are replayed or that overlap one another.